A note-taking app has months of saved conversations from Claude Sonnet 5 and wants to continue them on a newer model, with an occasional rollback. The developer plans to scrub the old thinking blocks, the reasoning sent back with earlier turns. There is no need. Every Claude model reads blocks from Claude Opus 4.8, Claude Sonnet 5, Claude Haiku 4.5, and earlier Opus, Sonnet, and Haiku models, so the upgrade keeps that reasoning.

The rollback is narrower. Those earlier models read blocks only from one another, so Sonnet 5 can't use thinking that a newer model, such as Claude Opus 5.5, added. Claude Opus 5 sits in between: it reads its own blocks and those of the earlier group, nothing else.

In either direction, change the model ID and send the whole conversation. A block the model can't read is dropped for that request without an error.